Halfway through a long research job, a data engineer named Tomás decides his agent on Amazon Bedrock needs different instructions, a different model and fewer tools. He wants to make all three changes in the existing conversation.

Only one of them is possible mid-session. In Claude Managed Agents on Amazon Bedrock (beta), the Update Session endpoint, `POST /anthropic/v1/sessions/{session_id}`, takes an `agent` body parameter for agent configuration changes, and only `tools` and `mcp_servers` can be updated through it. The system prompt and model are not among the updatable fields.

Timing matters as well: the session must not be running when the agent configuration is updated, so Tomás waits until the agent has stopped working. This body then removes all tools:

```json
{
  "agent": {"tools": []}
}
```

If his code serializes an unused field as `"agent": null`, the endpoint treats it as absent.